Claude Code, Anthropic's agentic coding tool for the terminal or IDE, takes just minutes to install, according to Anthropic's article "What are the key benefits of transitioning to agentic coding for software development?" Once it is installed, the developer navigates to the project directory and starts a session with this command:

```
claude
```

Claude Code then analyzes the project structure, identifies the framework and language patterns, and prepares to work with that specific development environment.